**Migrating off `fine-grained-tool-streaming-2025-05-14` gradually. What happens to each tool while the header is still being sent?**

The Claude API looks at each tool's `eager_input_streaming` field, the per-tool setting that replaces that beta header. Fine-grained streaming means tool input is sent without buffering or validation, and while the header remains on the request:

- A tool with the field unset gets fine-grained streaming because of the header.
- A tool with `eager_input_streaming: true` gets it as well.
- A tool with an explicit `eager_input_streaming: false` stays on buffered streaming despite the header.

Once you remove the header, unset tools fall back to buffered streaming, so mark the ones that need unbuffered input with `true` first. The header also can't accompany a computer use or browser use toolset entry.